**Troubleshooting: a 404 error on a Claude API request that uses a file ID**

**Symptom.** An app that answers questions about an uploaded PDF worked yesterday. Today, after someone updated the document, its Claude API requests fail with a 404 error.

**Where to look.** Files stored with the Files API, the file storage part of the Claude API, are referenced by file ID. For a PDF, the ID appears in a document block, which is a content block with `type` set to `"document"` and a `source` of type `"file"`:

```python
{"type": "document", "source": {"type": "file", "file_id": file_id}}
```

Check which value `file_id` holds in the failing requests.

**Likely cause.** A request that names the ID of a deleted file fails with a 404 error. An uploaded file lasts until it is deleted, which in the Anthropic Python SDK happens through `client.files.delete(file_id)`. If the old PDF was deleted during the update while requests still carried its ID, those requests now point at a file that is gone.

**Fix.** The deleted file can't be recovered, so restoring it is not an option. Upload the current version of the PDF if that hasn't been done, save the file ID that comes back, and put that ID in the document block's `file_id` field.

**Prevention.** Replace files in this order:

1. Upload the new file and save its new file ID.
2. Switch your requests to the new file ID.
3. Delete the old file.

Deletion comes last so that no request is still using the old ID when the file disappears.